**Reviewing a teammate's `view` handler for Claude's text editor tool. Our tool config has `max_characters`, but the handler returns the whole file. Bug or fine?**

It's missing a step. The text editor tool runs client-side, so when the tool definition in your Messages API request sets `max_characters`, your code has to truncate the file contents to that many characters before returning them to Claude. With `"max_characters": 10000`, the handler takes the path from Claude's request, reads the file, shortens the text to 10,000 characters, and sends that in a `tool_result` content block inside a new `user` message. Also confirm that the tool type is `text_editor_20250728` or later, because earlier versions are not compatible with the parameter.